**Context and goals in AI Fluency for Scientists**

AI Fluency for Scientists (beta), a Claude Academy course, includes a part called "Give AI the context and goals it needs." Its premise is that AIs tend to give generic answers unless they have context about your work. It shows what an AI needs to know to be helpful and how to make that context persist between sessions. Learners come away with an AI that already knows their research, methods and goals, plus five experiments to try with it.